**Q: I'm nervous about PR Steward spending a lot on one stubborn dependency bump. Is there a ceiling per pull request, and can I change it?**

There is. Every pull request from a listed bot has its own spending limit, which covers all the sessions that Claude Code's PR Steward runs on it. The default is $10. To change it, set `max_usd_per_pr` to a number from 5 to 50 under `steward:` in `.claude/skills/steward/SKILL.md` on the default branch:

```yaml
steward:
  bot_authors: ["bot:renovate"]
  max_usd_per_pr: 20
```

A change can take up to five minutes to apply, and it reaches a given pull request the next time PR Steward starts on it. The limit isn't exact, because spend can pass it before PR Steward stops.